Some people who sign in through Anthropic's Microsoft Entra application may need the Claude for M365 add-ins without the right to invoke Claude on Amazon Bedrock at your AWS account's expense. In a Bedrock direct deployment, the IAM role's trust policy accepts tokens for each application ID it names, so the role stays open until all of those applications require user assignment. The fix is to register your own Entra application, move Bedrock sign-in to it, and require assignment there. The last step cannot be skipped: take Anthropic's application ID out of the trust policy.